**Q: Total beginner here. Does the Claude Academy course for Vertex AI show how to get set up and send a first call, or does it assume I already know that?**

Setup and first requests are part of the opening module. In the Claude Academy course "Claude with Google Cloud's Vertex AI", that module is named "Accessing Claude with the API", and its first three lessons are Accessing the API, Vertex AI Setup and Making a request.

The same module continues with six more lessons: Multi-turn conversations, System prompts, Temperature, Response streaming, Controlling model output and Structured data. Anyone looking for streaming or system prompts in this course will find them here, in the first module.